**Q: To reset a toolset's `default_config`, is `default_config: {}` the right move in an `ant apply` file?**

No. With the Anthropic CLI's `ant apply` (`ant` 2.18.0 or later), change or reset a key inside a field by writing out the full value you want, even when it is the default. Neither `{}` nor deleting the key is the way to do it.

```yaml
tools:
  - type: agent_toolset_20260401
    default_config: {permission_policy: {type: auto}}
```

Deletion carries two risks for a Claude Managed Agents resource. `ant apply` can report no change and keep the old value, and any other update to that resource can reset the key to its default without showing it in the plan. The same applies to `permission_policy` inside `default_config`. `metadata` differs: deleting one of its keys does remove it.